Productized is the interface option in Anthropic's launch-your-agent skill in which the founder's own app owns the user experience (UX) of an agent on Claude Managed Agents. The app creates sessions and vaults per user, streams events, renders outputs and surfaces tool confirmations. Building that app is the founder's job and not the skill's, but the build sheet, the interview's record of primitive decisions, supplies the API map for it.